`submission.md` is the post-send record that the takedown skill in Anthropic's claude-for-legal ip-legal plugin has Claude write once a DMCA notice has been submitted. Its location is:

```
<matter-folder>/takedown/<slug>/submission.md
```

The record lists the service provider, the designated agent used (an address or web form URL), the date submitted, the confirmation ID if one was returned, the URLs targeted, the counter-notice watch date (generally 10–14 business days), and legal hold refreshed.